A bakery owner keeps her books in QuickBooks and wonders whether a plugin she spotted in the Claude marketplace could handle her live accounts and routine bookkeeping. The plugin is Intuit Developer, and the answer is that it was built for a different job. Its listing states that it "is designed for developer onboarding and API setup, not for managing QuickBooks business workflows or production accounting data."

Her real ledgers are production accounting data, and her routine bookkeeping is a business workflow, so both fall outside the plugin's stated purpose. The intended user of Intuit Developer is a programmer setting up an integration with Intuit APIs. If she hired a developer to link her ordering system to QuickBooks, that person could use the plugin for onboarding steps such as app setup, OAuth setup and sandbox setup.